**Reading the tunnel's page to pick a path**

The route through a Claude Enterprise MCP tunnel compromise depends on what you see on the tunnel's page. With no **Connect tokens** section, or with a **Beta token** or **Beta** badge, begin with the response for research preview tunnels, and skip that only when it already sent you onward. Organizations lacking access to MCP tunnels get neither a banner nor a **Beta token**. They see a token that either reveals its value, which maps to the "This is a beta tunnel" steps, or allows rotation only, which maps to the **Beta token** steps. Its label is **Tunnel token**.